DNS rebinding lets a visited web page point its own hostname at `127.0.0.1` and reach a server listening on a laptop's local port. The TypeScript MCP server for Claude Managed Agents (anthropics/claude-quickstarts) shuts this off with a pair of checks. An unrecognized `Host` header gets a 421; recognized means the loopback names by default, or the entries in `ALLOWED_HOSTS`. An `Origin` header missing from `ALLOWED_ORIGINS` gets a 403, which affects browsers alone because server-to-server MCP clients omit `Origin`. Both checks are in `src/server-http.ts`.